**Checking compatibility before a switch**

A video-rendering assistant starts long jobs and reports them as still running while the chat goes on. Its developer wants smaller requests and asks what could block keeping the conversation on the server.

The candidate is message threads, in beta on the Messages API (`thread` parameter, header `message-threads-2026-08-12`). Two organization settings rule them out: HIPAA readiness being enabled, and Inference hooks being turned on. Under either setting, send the full conversation without `thread`.

Async tools are a partial case. A continue request, which sends only new messages, can return a 404 error if it includes a `tool_result` block with `status: "running"` or a later block for such a call. The rendering assistant sends exactly these blocks, so it should expect 404s. When the code is `thread_not_found`, it replays by sending the full conversation in a new create request.